Filling in an app inventory, Callum reaches a column asking what sign-in material each desktop app saves. His team uses Claude Desktop on 3P with brokered Microsoft Entra sign-in, and people stay signed in without prompts, so he guesses that the app keeps a long-lived token.

With sign-in through the OS identity broker (Web Account Manager on Windows, Intune Company Portal with the Microsoft Enterprise SSO plug-in on macOS), the broker holds the credential. It renews that credential silently from the device's primary refresh token. Claude Desktop stores only a reference to the signed-in account, and no refresh token.

One exception belongs in Callum's entry. If the sign-in falls back to the browser, which `"browserFallback": true` in `inferenceGatewayOidc` or `inferenceIdpOidc` allows on Claude Desktop 19.28495.1 or later, the app stores any refresh token that Entra ID returns.